When the Verification Portal answers **Refresh** with “No Claude Platform organization was found for this account”, the refresh of your linked cloud account did not link a Claude Platform organization. The remedy depends on timing. If you created the organization recently, let a few minutes pass and then click **Refresh** on the same account once more. That advice is specific to a recently created organization. For further help, contact your Anthropic account team or Anthropic support.